**Q: "Think the problem through before you answer." is in my system prompt, yet accuracy on my ranking task hasn't moved. No tools, Claude Sonnet 5.5, `between_tools`.**

That combination explains it. `thinking: {"type": "between_tools"}` runs Claude Sonnet 5.5 without up-front thinking, so in a request that has no tools the model goes straight to its answer. The line you added has no effect under those conditions, and accuracy is lower on tasks that need a few steps of working out, such as ranking items.

Change the thinking setting instead of rewording the prompt. Use adaptive thinking for reasoning tasks without tools, including the ones that must return JSON. Keep your line at the end of the system prompt: with adaptive thinking, it makes Claude Sonnet 5.5 think before answering more often.